In Anthropic's small-business plugin, the shared file `small-business/shared/personal-data.md` treats full bank account numbers and full routing numbers as fields that are never reproduced in any output. The rule covers the business's own numbers as well as those of anyone the business pays. The file sets a ceiling on what may be shown: "The last four digits or the bank name is the limit."